**Can we give Claude a browser inside Claude Desktop and limit which websites it visits? We're on a third-party deployment.**

Yes. Claude Desktop v2.2553.0 (2026-09-17) added `builtinBrowserEnabled` for third-party (3P) deployments, which offers a built-in browser in Cowork and Code sessions. Three companion keys control which sites Claude may open in it: `builtinBrowserDefaultDomainPolicy`, `builtinBrowserAllowedDomains` and `builtinBrowserBlockedDomains`. The default policy is `"allow"`, and `builtinBrowserAllowedDomains` applies under `"block"`. A later release, v2.9939.2 (2026-09-24), changed the `"allow"` behavior so that Claude asks before each action on a site that Anthropic's site-safety list flags for confirmation. Sites that the site-safety list blocks stay blocked under either policy.